`drawWithRetry(drawFn, maxRetries = 5)` is the helper that the Zoom plugin's camera mode guide (Anthropic's knowledge-work-plugins repository) offers for the CEF race in the Zoom Apps SDK, where drawing fails if the Chromium Embedded Framework has not finished initializing. After a failed attempt `i` it waits `200 * Math.pow(2, i)` milliseconds, giving 200 ms, 400 ms, 800 ms and so on. If the last attempt fails, it rethrows the error.

```javascript
async function drawWithRetry(drawFn, maxRetries = 5) {
  for (let i = 0; i < maxRetries; i++) {
    try {
      await drawFn();
      return; // Success
    } catch (error) {
      if (i === maxRetries - 1) throw error;
      await new Promise(r => setTimeout(r, 200 * Math.pow(2, i)));
    }
  }
}
```